**Slack plugin prerequisites**

The Slack plugin, which connects Claude Code and Cursor IDE to the Slack MCP server, has two prerequisites. First, the user needs either Cursor IDE or the Claude Code CLI installed. Second, the user needs access to a Slack workspace in which the workspace admin has approved MCP integration. The second condition is strict: the feature cannot be used until the administrator gives that approval.